**Q: Is `BUILD_PLAN_TEMPLATE.md` in `anthropics/riv2025-long-horizon-coding-agent-demo` just Markdown headings, given the extension?**

No. Despite the `.md` name, the template that Claude reads when helping write a project's `BUILD_PLAN.md` is laid out with XML-style tags. A `<project_specification>` element wraps everything, and each nested tag holds a comment describing what to fill in. Its sections include these, shown without their comments:

```xml
<project_specification>
  <project_name></project_name>
  <overview></overview>
  <technology_stack>
    <frontend_application></frontend_application>
    <data_layer></data_layer>
    <build_output></build_output>
  </technology_stack>
  <infrastructure>
    <cdk_stack></cdk_stack>
    <cdk_testing></cdk_testing>
    <database_design></database_design>
  </infrastructure>
  <api_contract></api_contract>
  <core_data_entities></core_data_entities>
  <pages_and_interfaces></pages_and_interfaces>
  <core_functionality></core_functionality>
  <aesthetic_guidelines></aesthetic_guidelines>
  <final_integration_test></final_integration_test>
</project_specification>
```

Three parts are grouped under `technology_stack` and three under `infrastructure`. The repository is an archived demo built for AWS re:Invent 2025.